Library authors and application authors have different options when adopting `anthropic` Python SDK 1.x and its `httpx2` HTTP layer, a fork of `httpx`. A library changes its import statements to `httpx2` wherever HTTP objects cross into or out of the SDK. The process-wide shortcut, which redirects `httpx` for all code in the process, is reserved for applications. A library never adds it to code that runs on import for its users. The shortcut in question is `httpx2.alias_httpx()`.